**Declaring an empty body when archiving a session thread**

Archiving a Managed Agents session thread (beta) is done with a `POST` that has no payload in any of the example calls. The platforms differ in whether the curl command states that explicitly. On Claude Platform on AWS, the SigV4-signed example adds no length header. On the Claude API (`api.anthropic.com`) and on Google Cloud (Anthropic managed, `claude.googleapis.com`), the Archive Session Thread examples declare the empty body with `Content-Length: 0`.